Which matters more for a young car-sharing startup: shipping ticket sorting this sprint, or being ready for the traffic of ten more cities? Its lead developer has a working Claude-based routing script and must connect it to the support ticket system.

The two integration approaches answer those priorities differently. Pull-based integration, where your code fetches the latest tickets on a schedule, is the easier one to implement. Its price is sensitivity to pull frequency: too high, and it might call the ticket system unnecessarily; too low, and routing might be overly slow. Push-based integration, where the ticket system sends a webhook event to your routing service, is the more web-scalable one. Its price is a public endpoint that you have to expose.

She weighs those trade-offs only among the options that her ticketing system's APIs allow, and wraps the script in a service either way.